# Troubleshooting: Size Limits with Claude Opus 4.5

**Symptom: a long report cannot be generated in one response.**
Claude Opus 4.5 has a maximum output of 64K tokens. For a synchronous Messages API call that needs more, Claude Fable 5.2, Claude Opus 5.6, Claude Sonnet 5.6 and Claude Haiku 5.5 each allow 128K.

**Symptom: the 300k output beta was expected to help.**
The beta header `output-300k-2026-03-24` raises the limit to as much as 300k output tokens, with two conditions. It applies on the Message Batches API, and it applies to these models: Claude Opus 5.5, Claude Opus 5, Claude Sonnet 5.5, Claude Sonnet 5, Claude Haiku 5.5, Claude Opus 4.8, Claude Opus 4.7, Claude Opus 4.6 and Claude Sonnet 4.6. Claude Opus 4.5 is not on that list. Choose one of the listed models and submit the work as a batch with the header.

**Symptom: the source material does not fit.**
The context window of Claude Opus 4.5 is 200K tokens, or about 150k words. A 300k-word archive is roughly twice that size. Each of the four current models named above has a 1M-token window.

**Symptom: the same text counts as more tokens on a newer model.**
A tokenizer splits text into tokens, and the current one arrived with Claude Opus 4.7. On it, 1M tokens covers roughly 555k words or 2.5M Unicode characters. Models before Claude Opus 4.7, including Claude Opus 4.5, fit words at a rate of about 750k per 1M tokens. By those ratios, 150k words that filled 200K tokens on Claude Opus 4.5 need about 270K tokens on the current tokenizer. The 300k-word archive needs about 540K tokens, which fits in a 1M window.